**Changing the subject doesn't clear a refusal**

A user whose question was declined moves on to an unrelated topic, and the Claude API declines again. The likely cause is that the earlier turn is still in the history being sent. Appending to that history usually returns `stop_reason: "refusal"` once more, as does repeating the original request on the same model. An application that uses message threads should open another thread at that point, except in the case of a declined summary. The SDK's thread helper opens the new thread automatically.